**Q: Good news, I think? No zeros anywhere in my Claude app's eval results. One oddity: `latency_s` shows the identical number on all 50 rows. Does that just mean the app is consistent?**

**A:** Almost certainly not. A metric that stays at one flat constant across every case is as suspicious as a zero, and it is almost never a genuine measurement. The likely explanation is a fault in the eval runner: a mismatched field name, a silent lookup failure, or a fallback default written in place of the real value after an exception. Trace where that number comes from before you use it. Each metric should be plausible as well as present, and a nonzero value can still fail that test.